**`with (...)` in Python, `close()` in TypeScript**

`with (...)` and `close()` are the two cleanup patterns for an agent that combines Claude's beta browser toolset with its beta computer toolset. The Python SDK pattern opens both instances in one block, where `MyBrowser` and `MyDesktop` are your driver classes and the tool runner call goes in the body:

```python
with (
    MyBrowser(backend, url_policy=url_policy) as browser,
    MyDesktop(display, confirm=confirm) as desktop,
):
    ...
```

The TypeScript SDK pattern is explicit instead: a `finally` block runs `await Promise.all([browser.close(), desktop.close()])`.